`GET /v1/organizations/invites/{invite_id}` is the Admin API endpoint that returns a single Claude Enterprise invite, identified by its ID. The Enterprise Admin API key making the call needs the `read:members` scope. With the Python SDK, the ID is passed as the argument to `retrieve`:

```python
client = anthropic.Anthropic()

invite = client.organization.invites.retrieve("invite_01QrStUvWxYzAbCdEfGhIj")

print(f"status: {invite.status}")
```